**Claude Code Review skipped my pull request and left a comment about budget. The odd part is that our admin says there's still a little money left. What happened?**

Claude Code Review skips reviews when any one of three things runs out:

* the monthly spend limit set for the Claude Code Review service
* your organization's overall monthly spend limit for usage credits
* your organization's balance of usage credits

It doesn't wait for exactly zero, which can explain your case. Reviews are also skipped as soon as the remaining amount is smaller than the expected cost of a single review. In all of these situations developers see a comment on the pull request. Your admin can check the limits and balance at claude.ai/admin-settings/usage.